A reviewing partner opens a risk document with a dozen references and wants to know where each one came from: a research database, the internet, the AI's memory, or the product team.

Anthropic's product-legal plugin, in the claude-for-legal repository, handles this through its feature-risk-assessment skill, which tells Claude to tag every citation in the Regulatory landscape and Precedent sections with its origin. Citations retrieved from a legal research connector are tagged `[Westlaw]`, `[CourtListener]`, `[regulator site]`, or with the MCP tool name. Those found by web search get `[web search — verify]`. Anything recalled from training data is marked `[model knowledge — verify]`. References supplied by the feature team are labeled `[user provided]`. With those tags in place, the partner can read down the two sections and see the origin of each reference beside it.